# README: `ask.rb`, a terminal script for quick questions to Claude

`ask.rb` sends one question to `claude-opus-5-6` with the Anthropic Ruby SDK and shows the answer as it is streamed.

```ruby
anthropic = Anthropic::Client.new(max_retries: 0)
stream = anthropic.messages.stream(
  max_tokens: 1024,
  messages: [{role: :user, content: ARGV.join(" ")}],
  model: Anthropic::Model::CLAUDE_OPUS_5_6
)

stream.text.each do |text|
  print(text)
end
```

## Output

`stream.text` is a streaming helper that yields just the generated text. The stream object has further helpers, covering accumulation and SDK-specific events, which this script doesn't need.

## Retries

The script sets `max_retries: 0` on the client so that a failure shows up at once. Remove that argument to restore the default of 2 retries, or three attempts altogether. In code that calls `anthropic.messages.create(...)`, a single call can carry its own limit through `request_options: {max_retries: 5}`.

## Signing in

People who authenticate with `ant auth login` should know that the SDK leaves the stored access token as it is. Once the token expires, requests end in an authentication error. Refresh it like so:

```bash
ant auth print-credentials --access-token > /dev/null
```

- Renewal happens when the token is already expired or will expire within 2 minutes, and the new token is saved.
- Keep the redirect to `/dev/null`; it prevents the token from showing in your terminal and logs.
- The SDK's next request uses the new token. A Ruby application that is still running needs no restart.
- A warning that the token couldn't be renewed means it is time to run `ant auth login` again.